**Tabnine's conversion and churn after integrating Claude**

Tabnine, an AI coding assistant, saw two business metrics move after it integrated Claude, according to Anthropic's case study of the company. Free-to-paid user conversions, meaning free users becoming paying ones, increased by 20%. Monthly customer churn, the loss of existing customers each month, decreased by 20-30%. Both results are reported for the period since the integration.